A staffing agency places contractors on client projects every week, and its operations developer is tired of clicking through screens to set up workspaces, check who did what, and copy spending into a spreadsheet. She wants a program to handle the chores.

On Claude Platform, that program needs an Admin API key or an admin token, the credentials that let software manage an organization. What the program can do depends on the credential it holds. The Admin API manages members, invites and workspaces. The Compliance API supplies activity records. The Usage and Cost Analytics API reports usage and cost.

She lists the jobs first and then picks credentials to match. In a Claude Console organization, for example, only a Console Admin API key reads the Compliance API's Activity Feed, while inviting members by default requires a token with the `org:admin` scope.